Choosing a key for recognizing repeated Claude Managed Agents webhooks comes down to which value survives a retry. The time in the `webhook-timestamp` header does not, because Anthropic writes a fresh one for each attempt, so two copies of one event would look unrelated. The identifier is assigned per event and is identical on every attempt. It appears both as the `webhook-id` header and at the top level of the payload, and that value, `event.id`, is the deduplication key.